An integrations engineer is designing one database table for all of her company's Cowork setting changes. She made every column required, and she wants to know which ones she can really count on before the import runs.

Seven activities in the Claude Compliance API feed (`GET /v1/compliance/activities`) share a common set of fields: `org_cowork_enabled`, `org_cowork_disabled`, `org_cowork_mcp_always_allow_enabled`, `org_cowork_mcp_always_allow_disabled`, `org_cowork_otlp_settings_updated`, `org_cowork_remote_enabled` and `org_cowork_remote_disabled`.

In each one, `actor` is not optional. It takes one of several shapes, such as `APIActor`, `UserActor` or `UnauthenticatedUserActor`, so her code must handle more than human users. The fields `type`, `id`, `created_at`, `organization_id` and `organization_uuid` are optional. `type` defaults to the activity's own name, and the two organization fields can be a string or null. Her import should accept records in which the optional fields are absent.